A build machine at Tomasz's company still runs a Rust toolchain that someone installed long ago. Tomasz administers it, and a developer has asked whether the machine can compile a new server that exposes tools to Claude for Desktop.

The answer depends on the compiler version. The developer is building a Model Context Protocol (MCP) server with `rmcp`, the MCP SDK for Rust. That crate declares Rust 1.88 as its minimum version, so the machine needs Rust 1.88 or higher. The other requirement is Cargo, which comes with the Rust installation and needs no separate setup.

Tomasz checks both from a terminal:

```bash
rustc --version
cargo --version
```

If `rustc` reports anything below 1.88, the toolchain does not meet the minimum that `rmcp` declares and has to be updated before the MCP server project is built there.